# Style Guide: Wording `deny_reason` and `reference_id` for Inference Hooks

When an AI security server for Inference hooks (Claude Enterprise only) returns `"action": "deny"` with HTTP 200, it may attach two optional fields. Each can be a string or null, and each has a different reader.

## `deny_reason`: write for the end user

- The person whose request was stopped reads this text, so explain the refusal in their terms.
- Stay within 500 characters and lead with the essential sentence, because anything longer is cut.
- Skip it on an allow, where it is ignored.
- Use wording that still makes sense partway through a response. A tool call frame, which asks for a verdict on tool calls, takes the same verdict body as a prompt. A deny there halts all the calls and ends the response with the denied-prompt error, your reason included. Text delivered before the first tool call stays delivered, so don't imply that it was withdrawn. An allow lets the calls run and the response continue.
- Don't depend on the text arriving for a file frame, where it might not reach the member.

## `reference_id`: write for later lookup

- The end user never sees it. Anthropic records it on the denial's `inference_hooks_request_denied` compliance activity.
- Use your own identifier for the evaluation, such as `scan_01HXPT4R9V`.
- Keep it opaque, with no request content and no personal data.
- Limit it to 50 characters drawn from `[A-Za-z0-9._:/-]`. A space or `#` makes it malformed.

## When a rule slips

Formatting faults never undo a deny. The long reason is truncated, the bad identifier is silently dropped, and the request is still rejected. Since the drop is silent, validate identifiers before sending them.